**Q: Three different ways of saying "not found" feels like overkill to me. Why doesn't the corporate-legal tabular-review skill just have one "N/A" value and keep the spreadsheet simple?**

The skill treats `not_present`, `unclear` and `needs_review` as three different pieces of information. Its own illustration is that a deal team handles "the contract is silent on assignment" very differently from "the assignment clause is ambiguous." The first describes a contract with no such clause, and the second describes a clause that exists but can't be classified with confidence. The third state, `needs_review`, marks something found that a human must decide. The tabular-review skill, which lives in Anthropic's claude-for-legal repository, says that collapsing these into one blank cell loses the distinction.